Priya runs IT for a logistics company where dispatchers have used `@Claude` in Slack for a while, each through their own linked account, and two engineers use Claude Code in Slack. She has heard a newer version exists and has started drafting a plan to remove the old app, install a new one, export history and teach everyone a new handle.

Most of that plan is unnecessary. Claude Tag replaces the earlier per-user Claude in Slack app, Claude Code in Slack included, in place. The Slack app Priya already has stays installed, people keep typing `@Claude`, and no data is migrated. Her planning should cover the two things that do change: who Claude acts as (one shared identity for the team in channels, instead of each person's account) and who sets it up (an Owner, once, instead of every user).